A person's name and a company domain are the inputs from which likely work emails are derived and then checked by Email Finder, a feature of the Enrichley plugin for Claude, according to Enrichley. The wider business contact data, Enrichley says, is drawn from public sources such as professional profiles, business registries and company websites, along with third-party B2B data partners.